**Q: What does a reviewer look at first on a pull request to the Anthropic Terraform provider?**

Breaking changes come first. The REVIEW.md file in the anthropics/terraform-provider-anthropic repository has every pull request reviewed for breaking changes first and everything else second. It calls compatibility the thing the repository "can least afford to get wrong". The reason lies in how people run Terraform: they apply configurations and state that they wrote months ago, unattended, gated on this command:

```
terraform plan -detailed-exitcode
```

The provider manages an Anthropic organization and Claude Managed Agents resources as code, and it is in public beta. The review order applies to every pull request all the same.